While debugging a Go program for a market research team, Aisha wants a record of what happened in one thread of a session. She has the thread's ID and does not want to start from the event list of the whole session.

The Anthropic Go SDK has a beta method scoped to exactly that: `client.Beta.Sessions.Threads.Events.List`. Its positional ID is the thread ID, not the session ID, and its params struct is `anthropic.BetaSessionThreadEventListParams`:

```go
var params anthropic.BetaSessionThreadEventListParams // fill in before calling
page, err := client.Beta.Sessions.Threads.Events.List(ctx, threadID, params)
```

The request goes to GET /v1/sessions/{session_id}/threads/{thread_id}/events. It returns `*pagination.PageCursor[anthropic.BetaManagedAgentsSessionEventUnion]`, which is the same paginated type that the session-level `client.Beta.Sessions.Events.List` returns, so Aisha's code for handling session events works with the same element type.